**Worked example: setting up a tribal court clinic in the legal-clinic plugin**

Suppose a professor who supervises a tribal court clinic runs `/legal-clinic:cold-start-interview`, the one-time setup skill in Anthropic's legal-clinic plugin (GitHub repository anthropics/claude-for-legal). She has seven documents to upload.

**Practice area.** Tribal court work matches none of the listed options. The skill names it among the practices that the standard categories assume away, and it tells Claude to invite a description in the professor's own words: what the clinic does, who it serves, which jurisdictions and forums, and what the work looks like. Claude is to build the clinic's profile from that account and flag which template fields were filled, adapted or left empty. The skill's reasoning is that "A profile built from a forced fit is worse than a sparse profile built from what's actually true."

**The rest of Part 1.** The standard questions cover the clinic's name and school, its numbers of students, active cases and supervising professors or attorneys, typical client situations, languages beyond English and common referral sources. For a clinic like this one, Claude offers to skip or adapt questions that don't apply.

**Jurisdiction.** Part 2 normally captures the state, the primary county or district court or courts, and local rules or standing orders that diverge from state defaults. Those answers drive filing formats, research scope and default deadline calculations in `/draft`, `/research-start`, `/memo` and `/deadlines`.

**Documents.** Seven is fewer than ten, so the profile is flagged LIMITED DATA. Her plugin still works. However, `/draft` falls back to state defaults instead of local formatting, `/client-letter` uses generic templates that lack the clinic's voice, and `/ramp`, the student onboarding, teaches commands without the clinic's own procedures.